Rewriting an automatically raised spend limit with its current amount does not make the raise permanent; the raise stays and the revert still comes. Writing any other amount before the revert, whether in claude.ai or through the Claude API, cancels the raise and the revert permanently, and restoring the raised figure afterward does not bring them back. A fresh raise can begin on that limit through a later period's automatic approval. On the beta spend limit object for a Claude Enterprise member's per-user limit, the cancellation shows as `auto_raise` turning `null`.